**Can I get a Claude agent to wrap up faster without switching to a smaller model?**

You can, by giving it a clock. Tell the model that time matters, and show it how much time has elapsed during the run. In Anthropic's tests, runs set up this way finished in 7% to 47% less time.

The speed has a price: scores fell by a few points. That makes the elapsed-time clock one of Claude Platform's tradeoff levers rather than a free win like prompt caching. The range is wide and comes from Anthropic-internal tests that are directional only, so compare both run time and quality on your own agent before adopting it.